A Model Context Protocol proposal (SEP) is incomplete if it skips any of seven parts: Abstract, Motivation, Specification, Rationale, Backward Compatibility, Security Implications and Reference Implementation. Each appears as its own heading in the markdown file, after the title and header fields. The rule that every SEP must contain them comes from SEP-1850, the PR-Based SEP Workflow process proposal dated 2025-11-20. It is now Final and describes the design as accepted, with the current MCP specification authoritative for later requirements.